**More tools should make my agent more capable, right? So why not load them all and skip tool search?**

Loading everything has two costs as a tool library grows, and tool search in the Claude Agent SDK exists to address both. The first is context efficiency. Tool definitions take space in the context window, and 50 of them can use 10-20K tokens, which leaves less room for the work itself. The second is tool selection accuracy, which degrades once more than 30-50 tools are loaded at the same time. Tool search avoids both problems by having the agent search the catalog and load only the tools it needs, rather than carrying every definition from the start.